An appliance-repair guide service answers technicians' questions with Claude. A regional repair chain has just been approved by Anthropic, and the service keeps the storage bucket on the chain's behalf. While writing the routing notes for teammates, the developer needs to record where the chain's questions go and whether that destination has any content limits.

Under Enterprise Frontier Safeguards (EFS) on Claude Platform, the bucket holder decides the route. Because the platform holds this customer's bucket, requests go through the workspace with EFS on, each carrying the chain's user profile ID in the `anthropic-user-profile-id` header. A customer holding their own bucket would use their linked workspace.

The notes also need one absolute rule: protected health information must never be sent to a workspace with EFS on. If the chain is the platform's first EFS customer, the setup is verified before any real requests are sent.